cloudflared is the component of an MCP tunnel stack on Claude Platform (research preview) that makes the outbound connection to the tunnel edge. Its logs come first whenever the tunnel won't connect. Read them with two common causes in mind. One is a bad `TUNNEL_TOKEN`, meaning the value is missing, has expired, or was copied incorrectly. The other is a firewall that blocks outbound TCP/UDP traffic on port 7844 to the edge.